**Is there a cap on how many skills my MCP server can offer in Claude Code, or on how big each one can be?**

Claude Code shows up to 100 skills from each MCP (Model Context Protocol) server. Separate size limits apply to skills that go through Anthropic's security scan: each scanned skill is limited to 16 MiB and 512 files.

The scan covers skills from some connectors, namely third-party Anthropic Directory connectors added on claude.ai and custom connectors while an Enterprise organization keeps security scanning turned on, with some exceptions. Anthropic doesn't scan skills from other servers, including Directory servers added with `claude mcp add`. The 100-skill cap counts per server, while the 16 MiB and 512-file limits count per scanned skill.